Sofia is adding a second screen to a museum kiosk, and it should echo the text that the guide agent displays. She needs each piece of text along with identifiers for sorting the pieces into the right message and turn.

The kiosk runs on the Claude Agent SDK for TypeScript, so she writes a hook callback for the `MessageDisplay` event. Its input has five event-specific fields, none of them optional:

```typescript
type MessageDisplayHookInput = BaseHookInput & {
  hook_event_name: "MessageDisplay";
  turn_id: string;
  message_id: string;
  index: number;
  final: boolean;
  delta: string;
};
```

`turn_id`, `message_id` and `delta` are strings, `index` is a number, and `final` is a boolean. Sofia forwards all five to the second screen, where she groups entries by `turn_id` and `message_id` and renders the `delta` string.